**The branch in the cowork-plugin-customizer MCP workflow**

The MCP workflow of the cowork-plugin-customizer skill, in Anthropic's anthropics/knowledge-work-plugins repository, splits on whether the user's tool is already known from an earlier phase. If it is, Claude is told to search for that specific tool to get its `url` and skip ahead to the connect step, step 5. If it isn't, Claude is told to call `search_mcp_registry`, the MCP directory search tool, with the keywords mapped to the tool's category, then show all results and ask the user which one they use.